**Parallel investigation to lower MTTR**

To help cut mean time to resolution (MTTR), Anthropic's CI team has several leads investigated at once. Executor subagents look into Grafana, PagerDuty, GitHub, Kubernetes, the log store and Slack incident channels, reached through MCP Connectors. Their findings return to the orchestration agent that launched them, which combines everything into one coherent situation report (SITREP). According to engineer Sachin Malhotra's August 2026 article, this orchestrator-and-executor arrangement is a dynamic workflow started by Claude Tag.